**Q: Can I put my `PreSkillShellCommand` guard in the skill's own frontmatter so it travels with the skill?**

Not if it has to block. In Claude Code (v2.1.332 or later for this event), a skill's injected commands, the shell commands that run while it loads, run without the hooks in that skill's own frontmatter on its first load in a session and on loads inside a subagent. A forked skill's injected commands run without the hooks in its own frontmatter or in its subagent's definition.

Define a blocking `PreSkillShellCommand` hook in a settings file, such as managed settings, or in a plugin instead.